Wei has three data tools linked to Claude and is drafting a request for a deal model. He isn't sure how to tell Claude which tool to use for what.

The example prompt in Claude Academy's "Build financial models" use case gives each connector (a link between Claude and a data platform) its own job:

- **Daloopa** supplies the target company's history. The prompt asks Claude to search for MediTech Solutions and pull its historical revenue, EBITDA margins, customer metrics and growth rates.
- **S&P Global** supplies comparables, meaning public companies in the same sector, with their current trading multiples, growth rates and margin profiles. These validate the 7.0x exit assumption.
- **Box** supplies the firm's investment committee (IC) template. Claude searches the "IC Templates" folder and uses the private equity model format as the structure.

Wei can follow the same pattern, writing one short instruction per connector.